A library-catalog service sends raw HTTP requests to Claude to describe scanned book covers. Its developer is switching from the first-party Claude API to Claude Platform on AWS, which Anthropic operates and AWS bills, and she wonders how much request code to rewrite.

The API endpoints stay the same. Three things differ: the base URL, the authentication method and the `anthropic-workspace-id` header, which identifies the workspace that a request targets.

| Request type | `anthropic-workspace-id` |
| --- | --- |
| Messages API | Required |
| Models API | Required |
| Files API | Required |
| Claude Managed Agents endpoints | Required |
| Admin API | Not required |

The rule is that inference and resource requests need the header. Her cover uploads through the Files API and her description calls through the Messages API both carry it, while an Admin API script can leave it out. The SDK's beta client for Claude Platform on AWS (`AnthropicAWS` in Python) handles the header itself.